Issue keys like CAN-123 in the Canopy app are generated with a project's `issueCounter`, and each project carries a unique uppercase `key` ("CAN", "PROJ") of up to 10 characters. New issues can be auto-assigned through the optional `defaultAssigneeId`, while workflow customization and permissions live in `settings`. Other fields are the uuid `id`, a required `name` (maximum 100 characters), an optional markdown `description`, `leadUserId`, `createdAt`, `updatedAt`, a hex `color`, an emoji or named `icon` and the boolean `isArchived`. Together they form the project entity described in the Canopy build plan of the archived anthropics/riv2025-long-horizon-coding-agent-demo repository.